**I'm provisioning secrets for two jobs: one audits a Claude Tag Bundle's GitHub lists, and the other rewrites them. What kind of key and scopes apply?**

Both jobs authenticate with an Enterprise Admin API key, placed in the `ANTHROPIC_API_KEY` environment variable. The scopes split by operation: `read:claude_tag` is for reading a Bundle's write access and read-only lists, and `write:claude_tag` is for changing them.

The audit job reads, so it needs `read:claude_tag`. The rewrite job needs `write:claude_tag`, plus `read:claude_tag` if it fetches the current lists before updating, which is wise because an update replaces each list it sends. These requirements come in addition to the general Claude Tag API prerequisites. The API is a beta with header `experimental-claude-tag-2026-10-21`, open to Claude Enterprise organizations only.